# The code execution tool in a Messages API request

The code execution tool lets Claude run commands in a sandboxed container during a Claude API call. It is switched on by an entry in the `tools` array that carries a versioned `type` and the name `code_execution`. None of the three current versions needs an `anthropic-beta` header. In the Python SDK:

```python
import anthropic

client = anthropic.Anthropic()

response = client.messages.create(
    model="claude-opus-5-6",
    max_tokens=4096,
    messages=[
        {
            "role": "user",
            "content": "Use the code execution tool to calculate the mean and standard deviation of [1, 2, 3, 4, 5, 6, 7, 8, 9, 10]",
        }
    ],
    tools=[{"type": "code_execution_20250825", "name": "code_execution"}],
)

print(response.to_json())
```

That single entry grants two capabilities automatically. Bash commands are shell commands for system operations. File operations cover creating, viewing and editing files, which includes writing code. Claude may mix the two freely inside one request. Python work uses both: the interpreter is pre-installed in the container, and a supported model such as `claude-opus-5-6` writes a script with the file operations sub-tool and then launches it with a Bash command.

Execution happens on the server. The API runs each command and hands the outcome to Claude before the request finishes, so the application neither executes the code nor sends `tool_result` blocks for it. Timing differs in one case: if Claude also calls a client tool (one the application implements), the code execution result is delivered in a later response.

The printed JSON records the work in order. Each `server_tool_use` block holds a command that Claude ran, and these blocks are interleaved with their tool result blocks. Claude's text follows them. At the top level sits a `container` object, and its `id` can be reused in later requests.